A platform engineer at a weather data company, Adaeze, is reviewing a pull request that points the team's Anthropic storage registration at a differently named bucket. It looks like a one-line edit, and she wants to know what Terraform will do with it.

Terraform will destroy the resource and re-create it. In the public beta Anthropic Terraform provider, `anthropic_beta_external_storage` describes a bucket in the organization's own cloud account that Anthropic writes inference data to. Its only required argument is `provider_config`, with the optional nested attributes `aws` and `gcp`. `provider_config` cannot be updated in place, so changing it replaces the resource. If the storage is in use, the API refuses the delete and the replacement fails.

```terraform
resource "anthropic_beta_external_storage" "example_beta_external_storage" {
  provider_config = {
    aws = {
      account_id  = "111122223333"
      bucket_name = "acme-safety-retention"
      region      = "us-east-1"
    }
  }
}
```